Managing an agent's persistent memory from a terminal does not require writing SDK code or assembling HTTP requests by hand. Claude Managed Agents keeps that memory in memory stores, a public beta feature whose text files carry over from one session to the next, and the `ant` command-line tool has commands for them. Those commands are invoked as `ant beta:memory-stores ...`, where the ellipsis stands for the rest of the command.